**I set `sshHostSandboxUnavailable` to `Warn` and now Claude Desktop is blocking SSH sessions. Isn't that the permissive option?**

The capital letter is the cause. Claude Desktop expects `refuse` or `warn` in lower case, and any other value that isn't empty counts as `refuse`. Your `Warn` therefore stops Code sessions over SSH on hosts where the sandbox from your policy can't start. Change it to `warn`, and those sessions run with a warning instead, with shell commands able to run outside the sandbox.

Tell your users before you make the correction. Expect Claude Desktop to ask people to restart it after this key changes, and that includes users who never work over SSH.